A chief operating officer at a logistics company has watched several small AI trials run for months, and her board wants to know whether the large consulting firms expect such trials to become everyday business systems soon. Anthropic's 2026 State of AI Agents report addresses this in Chapter 06, "Outlooks and perspectives." It says that leading services providers see 2026 as marking AI agents' transition from pilots to production systems. The chapter presents three outlooks she can cite by name. Accenture expects conversational interfaces to define enterprise AI. Boston Consulting Group (BCG) expects 2026 to be the year agents drive real business impact. Deloitte expects workforce transformation to determine who wins. These are the firms' forecasts, and the chapter adds that Anthropic's 2025 Economic Index shows the shift already underway.